Without running anything, a developer at a catering company jotted "about 1.5 s faster" beside an idea to trim the prompt of their menu-proposal generator. He had reasoned it out from the prompt's length, and the number was about to go into a status email.

On the Claude API, an estimated latency gain must not look like a measured one. Seconds come only from timing. Until the change has been timed, he should size it on a three-step scale of largest, medium or small, relative to the other ideas. The email could say "trim unused prompt content: medium, not yet timed." To earn a figure in seconds, he times the current setup beside the change in one run, on the same tasks and from the same client, because latency varies with traffic load and time of day. That run is billed.